Anthropic's controlled study of Claude Code's auto mode, reported in August 2026, used 1,053 paid professional testers hired through a research vendor. They worked in a test environment set up for the study, not in their own codebases or on real projects. Participants knew they were being evaluated but weren't told which behavior was being measured. Partway through each session, a single permission prompt was swapped for a clearly dangerous command. Only the text of the prompt was changed, so approving it never caused anything dangerous to run.